A technical writer, Oskar, uses Claude Code to check the pages of a product manual. He keeps sending the same instruction, to look for broken links and report them, after each round of fixes. Every time he selects his earlier message with the mouse, copies it and pastes it back in.

The arrow keys remove that step. In Claude Code, ↑ and ↓ scroll through your prompt history, so Oskar can bring back the instruction he sent a moment ago without copying anything. For a prompt from much earlier, Ctrl + R is the companion shortcut: it runs a reverse search through the same history. Claude Code's shortcuts are not identical everywhere, since they vary slightly by terminal and IDE, so Oskar can press `?` during a session to confirm the list that applies to him.